**Decision guide: does Claude Managed Agents fit your data handling terms?**

Claude Managed Agents is a beta feature in which Claude works autonomously in sessions, using built-in tools known as the agent toolset. Its data handling terms can settle early whether it suits a project. Work through these questions.

**Does the project require HIPAA eligibility?**
If so, Managed Agents does not qualify. It is not eligible for HIPAA, and that status covers every Managed Agents sub-feature. Limiting an agent to a few tools from the agent toolset does not alter the answer.

**Does the project require zero data retention (ZDR)?**
Managed Agents and its toolset are not eligible for ZDR. One exception exists: self-hosted Managed Agents under Legacy ZDR. Both conditions matter, since the exception names self-hosting and Legacy ZDR together. It is an exception to the ZDR status only, and the HIPAA status has no such carve-out.

**Does neither requirement apply?**
Then the point to plan for is persistence. A session is a stateful resource, and its transcript stays until you delete it. Decide who deletes transcripts and when.

**Which calls do these terms cover?**
They apply to three endpoints:

* `/v1/agents`
* `/v1/sessions`
* `/v1/environments`

A review that examines only session traffic is therefore incomplete, because the agent and environment endpoints fall under the same terms.